An engineer at a sales-forecasting startup is drawing a diagram for his team. The startup's customers apply to Anthropic for zero data retention (ZDR), and he can't work out which agreement switches on what.

On Claude Platform, three separate pieces are involved when a vendor's customers ("end customers") apply to Anthropic directly:

- The vendor's Legacy ZDR arrangement provides ZDR.
- The Platform Zero Data Retention terms, which the vendor's admin accepts in the Verification Portal, extend that ZDR to the Covered Models that those terms cover.
- Anthropic's approval sets which end customers can use ZDR on those models.

His diagram therefore needs all three boxes. The startup holds the arrangement and accepts the terms, but a given customer may use ZDR on those Covered Models only after Anthropic approves that customer.